**We have a parent organization and several others. If one key reads plugins from each by setting `organization_id`, do I get 300 reads a minute per organization I query?**

No. In the Claude Enterprise Plugins API, a read that passes `organization_id` is counted by where the key comes from, not by the value you pass. It counts against the limit of the organization in which the API key was created. If the key has no organization of its own, the read counts against the parent organization's limit.

All of the reads from your single key therefore land in one allowance of 300 requests per minute, however many `organization_id` values you cycle through.